**Q: Layout for a company's own deals in the S&P Global IB tear sheet?**

A: Five columns, as set by the Investment Banking / M&A reference of S&P Global's tear-sheet skill:

| Date | Target / Divested | Deal Value ($M) | Type | Rationale |
|---|---|---|---|---|
| | | | Acquisition / Divestiture | |

Deal Value has to stand as a dedicated column. Folding the amounts into a Notes or Rationale column is not allowed, because bankers scan for numbers and a separate column makes that possible. Type records whether the deal was an acquisition or a divestiture. When no deals are found for the company, the tear sheet reads "No disclosed transactions in the last 5 years."